After upgrading the Anthropic Python SDK from 1.15.0, Natasha reviews the loop that reads streamed output from Claude. It matches each event against a fixed list and raises an exception for anything else, and she wonders whether that final branch can now be reached.

It can. In version 1.16.0, released on 2026-10-20, the SDK's client began yielding server-sent events whose event names it does not recognize. Server-sent events are the named messages that a server pushes over a streaming response. On 1.16.0 or later, events with unfamiliar names are passed to her code, so Natasha should replace the exception with a default branch that logs or skips the event and lets the loop continue.